Two teammates hit rejected requests through the Claude apps gateway on the same afternoon. Sofia read `prompt is too long`, while Kwame got `upstream rejected the request`. They assumed one setup was misconfigured.

Both messages can be correct. For a `400` or `413` from an upstream other than `provider: anthropic`, the text depends on the error's format:

- **Anthropic's standard error envelope:** the developer sees the upstream's own message, such as `prompt is too long`. Claude Platform on AWS, Agent Platform and Microsoft Foundry return this envelope for model API rejections.
- **The provider's own shape:** the developer sees a `capability_rejected:` token. If the gateway can't classify the rejection, it shows `upstream rejected the request` for a `400` or `request too large for this upstream` for a `413`.

Keeping the message or substituting the token requires gateway v2.1.233 or later. Kwame's full error text is in the operational log.